Oluwaseun builds Java services for a shipping company and lets Claude Code, Anthropic's agentic coding tool, run his builds in its sandbox. After updating, his Java tools can no longer reach the network, and his builds stall while fetching dependencies.

The likely cause is a change in Claude Code 2.1.345. That release changed the sandbox to look for the package `@anthropic-ai/sandbox-runtime` on the PATH, the list of folders that a shell searches for programs. The changelog names his symptom directly and gives the remedy: if Java tools lose the network, reinstall that package with this option:

```
--prefix ~/.npm-global
```

So Oluwaseun reinstalls `@anthropic-ai/sandbox-runtime` with that prefix and tries his build again. The advice is conditional, and it is aimed at people whose Java tools have lost the network.